Step 6 of the competitive-analysis skill in Anthropic's anthropics/financial-services repository covers competitor deep-dives and asks for two tables per competitor. The metrics table has eight rows: revenue, growth, gross margin, market cap, profitability, customers, retention and market share. The qualitative table follows this template:

```
| Category | Assessment |
|---|---|
| Business | What they do (1 sentence) |
| Strengths | 2-3 bullets |
| Weaknesses | 2-3 bullets |
| Strategy | Current priorities |
```